**A daemonized service outlives its Claude Code session**

Suppose a session launches a service that daemonizes, so the shell command returns while the service continues in the background. Stopping that session won't terminate the service, because the Claude Code self-hosted runner doesn't signal processes still alive after their shell command exited. What removes them is tearing down the container or VM that hosts the runner, the practice known as ephemeral, per-session containers. This applies to self-hosted environments, in public beta for Team and Enterprise plans.